A skip, in the measured search that compares latency levers (changes that can shorten the wait) for a Claude API workload, leaves a lever out of testing entirely. It is the one decision that the eval never gets to correct. For that reason a skip marked "not available" has to be confirmed on the lever's own documentation page, freshly fetched. A cached platform availability table is never enough by itself.